**Design note: what changes for the local GitHub connector when Claude Desktop updates**

An organization running Claude Desktop on third-party inference should review its built-in GitHub connector entry (`server` set to `github` in `managedMcpServers`) before devices update, because these versions change what Claude or users can do under an unchanged configuration.

**Background: the irreversible tools.** The entry's `toolPolicy` sets an approval state per tool. An `allow` for `"*"` leaves out `merge_pull_request`, `push_files`, `create_or_update_file`, `delete_file`, `actions_run_trigger`, `pull_request_review_write`, and `delete_repository`. Users can still grant one of these seven an approval for the rest of a task, unless the admin sets that tool to `ask`.

**19.28495.1 or later: exact names count.** An `allow` that names one of the seven tools exactly takes effect, following the rules used for the Microsoft 365 send tools. A rule written earlier, such as an `allow` for `delete_repository`, starts working once the device updates. Admins who want a prompt before every call should switch the tool to `ask` ahead of the update.

**19.39161.1 or later: Auto mode writes without a prompt.** A task in Auto mode can call write tools with no prompt, and that includes the irreversible ones. Keeping the prompt has to be configured before devices update, by following the guidance for write tools in Auto mode.

**20.12914.0 or later: repository files in projects.** Users can add files from a GitHub repository to a project, unless `projectCoordinatorEnabled` is `true`. Claude Desktop copies the files to the project's folder on the device with the user's sign-in to this connector, and **Sync now** fetches newer versions. Plan for repository content being stored on devices.